**Code review: a thinking-mode switch in a Python service on the Claude API**

The pull request adds a flag that moves requests back from adaptive thinking, where `output_config.effort` sets the reasoning depth, to extended thinking, where `budget_tokens` sets a fixed budget.

```python
def thinking_settings(use_budget):
    if use_budget:
        return {"thinking": {"type": "enabled", "budget_tokens": 10000}}
    return {
        "thinking": {"type": "adaptive"},
        "output_config": {"effort": "high"},
    }

response = client.messages.create(
    model=model,
    max_tokens=16000,
    messages=messages,
    **thinking_settings(use_budget),
)
```

**Comment 1: tie the flag to the model.** `model` is a free variable here, and the budget branch isn't valid for every value of it. On `claude-opus-4-6` and `claude-sonnet-4-6`, sending `"enabled"` with `budget_tokens` again is the way to undo the migration. Claude 4.7 and later models, such as Claude Opus 5.6, answer `"enabled"` with a 400 error, so they have no way back to a budget. Please refuse `use_budget=True` for those models before the request is sent.

**Comment 2: read the flag once per turn.** This function runs before every call, so the setting could flip partway through an assistant turn. A budget on Claude Opus 4.6 or Claude Sonnet 4.6 should be restored between turns. Read the flag when a new turn begins and keep that value until the turn is over.

**Comment 3: mention caching in the docstring.** Thinking settings belong to the cached prompt. The first request after the flag turns on misses the prompt cache, and the same thing happens on the first request after a switch to adaptive thinking. Whoever flips the flag should know that this miss is expected.